**Reading `retry-after` from a failed request in Java**

*Anthropic Java SDK. A request gets an error response and I want its headers. How?*

Catch `AnthropicServiceException` and call `headers()` on it. Each exception that the Anthropic Java SDK throws for an API error response extends that class, so a single `catch` block gives you header access across error responses.

```java
try {
    client.messages().create(params);
} catch (AnthropicServiceException e) {
    System.out.println(e.headers().values("retry-after"));
}
```

In this snippet, `client` is an `AnthropicClient` and `params` is your `MessageCreateParams`. Note the return shape: `e.headers().values("retry-after")` gives you that header's values as a list, not as one string. Pass a different header name to `values(...)` to read another header.